**Q: The Zoom plugin's Windows join sample pulls in a JSON header. I assume that isn't part of the Zoom Video SDK and I only need it for the config file?**

You have it right. In the Session Join Pattern example from the Zoom plugin in Anthropic's knowledge-work-plugins repository, `<json/json.h>` is marked optional and serves only to parse the config file. The SDK headers are the three whose names begin with `zoom_video_sdk`, and after the includes the file declares the `USING_ZOOM_VIDEO_SDK_NAMESPACE` macro:

```cpp
// SDK headers
#include "zoom_video_sdk_api.h"
#include "zoom_video_sdk_interface.h"
#include "zoom_video_sdk_delegate_interface.h"

// JSON parsing (optional - for config file)
#include <json/json.h>

USING_ZOOM_VIDEO_SDK_NAMESPACE
```

The example's `main.cpp` also includes `<windows.h>` and standard C++ headers such as `<iostream>`, `<thread>` and `<chrono>`.